Before logging a week of work, a first-year associate needs to locate the right client and matter, read the billing guidelines, and pick the correct classification code. His firm uses PointOne, the AI-powered timekeeping and billing-compliance platform for law firms, and he would like to ask for all of this in one conversation with Claude.

The PointOne connector from the Claude marketplace covers these lookups. It gives Claude access to the PointOne workspace of whoever is signed in. Inside that workspace, Claude can find clients and matters, review billing guidelines and classification codes, summarize time, check existing compliance findings, and view active timers. So the associate can ask Claude to find the matter, show the guidelines and codes, and summarize his time. Every request remains subject to his permissions, firm settings, ownership restrictions, and ethical walls.